`base64.standard_b64encode` prepares a web-hosted image for Claude's token counting endpoint, which rejects `url` image sources. The Python code below downloads Anthropic's example JPEG with `httpx2`, encodes it, and passes it to the SDK's `client.messages.count_tokens` as a base64 `image` block. With the text "Describe this image" on `claude-opus-5-6`, the estimate is 1028 input tokens.

```python
import base64
import anthropic
import httpx2

image_url = "https://platform.claude.com/docs/images/vision-example.jpg"
image_data = base64.standard_b64encode(httpx2.get(image_url).content).decode("utf-8")

client = anthropic.Anthropic()
response = client.messages.count_tokens(
    model="claude-opus-5-6",
    messages=[
        {
            "role": "user",
            "content": [
                {
                    "type": "image",
                    "source": {
                        "type": "base64",
                        "media_type": "image/jpeg",
                        "data": image_data,
                    },
                },
                {"type": "text", "text": "Describe this image"},
            ],
        }
    ],
)
print(response.json())  # { "input_tokens": 1028 }
```